**Q: Total beginner here. In the Claude and LangChain RAG example, where does the agent's "knowledge" actually come from?**

A RAG (retrieval-augmented generation) agent answers with the help of text that it retrieves, so the first thing it needs is a place to pull that knowledge from. The Claude Cookbook tutorial "Claude RAG agents with LangChain v1", published March 14, 2024, uses v2 of the AI ArXiv dataset, hosted on Hugging Face Datasets.

Two similarly named versions exist. The Python notebook uses `jamescalam/ai-arxiv2-chunks`, which is prechunked: the paper text is already split into smaller pieces. The raw version is `jamescalam/ai-arxiv2`. To follow the tutorial as written, pick the name ending in `-chunks`.